A security tooling developer is testing her certificate renewal procedure and wants evidence that a live Claude Code session really switched to the new certificate and key.

Debug logging shows this for mutual TLS (mTLS) client files. She starts the session with it enabled:

```bash
claude --debug
```

Output goes to `~/.claude/debug/<session-id>.txt`. After replacing the files at the same paths, she searches the log for this line, which confirms that Claude Code picked up the rotation:

```text
Stale connection — reloaded rotated mTLS client material
```

An absent line needs careful reading. Claude Code can also pick up rotated files while it applies settings, and in that case it doesn't write this message. A missing line, taken alone, is therefore no proof that the rotation failed.